# Logs and Images in the Life of an MCP Tunnel

Three protections come built into the MCP tunnel architecture on Claude Platform: connections are outbound-only, traffic is encrypted end to end, and IP addresses are validated. These defaults are strong, yet they do not settle the matter alone. The security of the tunnel stack, the set of deployed components that includes the proxy and cloudflared, also rests on the operator's configuration and daily operation. Logging and image management are two parts of that work.

Logs matter at two different moments. In normal operation, the operator monitors what the tunnel stack emits and sets alerts for warnings, errors and traffic patterns that look unusual. After a suspected compromise, logs become a gate on recovery. The operator re-provisions a fresh tunnel but does not bring it online until three sets of logs have been inspected for the window in which the compromise may have happened: the proxy's, cloudflared's and the MCP servers'.

Image management combines two habits. The operator keeps images updated by following new proxy releases, and pins each image by its SHA-256 digest.

These practices apply to a feature that is still in research preview on Claude Platform, and trying it requires an access request through the form at claude.com/form/mcp-tunnels. Organizations running MCP tunnels in Claude Enterprise use that product's own procedures to track expiry dates, respond to a compromised tunnel and remove a tunnel.